**Reply to a colleague reviewing our MCP tunnel test host**

You asked three things about the stack I installed by hand with Docker Compose. MCP tunnels on Claude Platform are in research preview, and the compose file is a reference approach that we are responsible for adapting to our own security requirements.

*Why is there a CA on the host?* The proxy listens on `:8080` over plain WebSocket, and an inner TLS handshake takes place inside that stream. Anthropic verifies the handshake against the certificate authority (CA) we register in the Claude Console. After `mkdir -p mcp-tunnel/{data,config}` and `cd mcp-tunnel`, I used `openssl req -x509` to create a self-signed RSA 2048 CA with subject `/CN=mcp-tunnel-ca` and `-days 3650`, written to `data/ca.key` and `data/ca.crt`. Three `-addext` options set `basicConstraints=critical,CA:TRUE`, `keyUsage=critical,keyCertSign,cRLSign` and `subjectKeyIdentifier=hash`, so the result satisfies the certificate requirements regardless of the distro's `openssl.cnf`.

*How was it registered?* On the tunnel detail page I opened **Certificates**, clicked **Add certificate** and pasted the output of `cat data/ca.crt`. Uploading a `.pem`, `.crt` or `.cer` file through **Choose file** is the alternative. The **Needs certificate** badge next to the tunnel's name is now gone.

*How are the containers restricted?* Both `cloudflared` and `mcp-proxy` run digest-pinned images with these settings:

```yaml
restart: unless-stopped
user: "65532:65532"
read_only: true
security_opt:
  - no-new-privileges:true
cap_drop:
  - ALL
stop_grace_period: 30s
logging:
  options:
    max-size: "10m"
    max-file: "3"
```

The optional sample server, `hello-mcp`, is the exception. It runs the tag `python:3.13-slim` and keeps only `restart: unless-stopped` from that block.